People new to Claude often begin by asking how to describe what they need or how to safely share files and data. Once they hand Claude larger, more complicated work, a harder question appears: is Claude's answer correct? That concern with whether AI output is accurate and relevant can play out beyond the confines of the AI tool, which makes it hard to observe directly. Anthropic's Education Report on how people check Claude's work names it discernment and treats it as one of the most critical parts of AI fluency.